When the person using a Claude agent or chat is waiting for the completed answer or finished work, the delay that usually counts runs from the start of the task to its end. All model calls and tool runs fall inside that span. The quantity to reduce is therefore the whole task's time, measured as time to last token (TTLT), and the `/claude-api latency-optimize` workflow defaults to it for this kind of application.